Tools that patch `httpx` stop seeing SDK traffic once a project runs version 1.x of the `anthropic` Python SDK, whose HTTP layer is the fork `httpx2`. The failure is silent. On the HTTP mocking side, the signals to search for are `respx`, `pytest_httpx` / `httpx_mock`, `vcr` and `MockTransport`. On the tracing and APM (application performance monitoring) side, they are OpenTelemetry's `HTTPXClientInstrumentor` from `opentelemetry.instrumentation.httpx` and Sentry's `HttpxIntegration`.